**I read that Duvo's founders think retail back-office work is mostly automated already and they're just filling a couple of small gaps. Is that what they said?**

No, Marek Paris described a much larger opening. Paris is co-founder and CPTO of Duvo, a startup that builds AI agents on Claude for retail and CPG (consumer packaged goods) companies. In Anthropic's case study on Duvo he said: "There are dozens of high-value operational processes in this industry that have never had a proper system of action." The industry in question is retail and CPG. Duvo has a related term, "abandoned work," for processes worth millions that nobody runs because there aren't enough hours in the day.